**Q: I administer our Claude Enterprise account. As I understand it, the Auto model router stays off until I enable it, and I can limit it to certain roles. Correct?**

Correct on both points. Auto, the model router that entered beta for Claude Enterprise on December 14, 2026, is opt-in only. An admin can turn it on for the whole organization or for custom roles. For the members covered, Auto then becomes the default in the model picker. Being the default doesn't lock anyone in, because those members can still switch to any other model available to them.